# The Five-Step Pattern in the Zoom Video SDK for Web

The Zoom Video SDK for Web is a JavaScript library for building custom video sessions in the browser. The Zoom plugin's `video-sdk/web` skill, found in the partner-built folder of Anthropic's knowledge-work-plugins repository, teaches the SDK through one universal pattern of five steps:

1. Create the client.
2. Initialize the SDK.
3. Join the session.
4. Get the stream.
5. Use features and listen to events.

The pattern is laid out in `concepts/sdk-architecture-pattern.md`, which the skill calls its master document and tells developers to start from when implementing any feature.

Step four comes after step three for a concrete reason. The stream object is not available until the session has been joined, so `getMediaStream()` works only once `join()` has completed. An app that calls it earlier gets `undefined` back.

The command channel, which carries custom signaling between participants, depends on the join step too. Its accessor, `getCommandClient()`, must be called after `client.join()`, and its listeners must be registered after the join and not before it. On the Web, the accessor is named `getCommandClient()`; the name `getCmdChannel()` is not the one this SDK uses.

Step five pairs features with events because the SDK is event-driven. To render the video of participants, an app has to listen for events. The skill identifies three key ones: `peer-video-state-change`, `user-added` and `user-removed`.

These rules come from skill documentation based on Zoom Video SDK for Web v2.3.x.